**"Transcripts only come out through the Compliance API, so we have to poll." A colleague said this in planning. True?**

Not for a Claude Enterprise organization. Polling the Compliance API is one route, but Inference hooks give you a push-based alternative. With Inference hooks, Anthropic calls an HTTPS service that you operate, the AI security server, with a signed `POST` carrying the transcript of each governed request. Make that server always-allow: it replies `{"action": "allow"}` unconditionally and stores the frame after replying. The server then works as your archive, with transcripts arriving in real time and no polling loop to maintain.

Inference hooks are available only to Claude Enterprise organizations, and an administrator has to set your server's URL as the endpoint.